**Lecture notes: the easy and the hard cases of per-session overrides**

*Recap.* In Claude Managed Agents (beta), Claude's behavior in a session is defined by the agent, which supplies the model, the system prompt, the tools and the MCP servers. A create request points to the agent in one of three ways: an ID string, a pinned-version object (`type: "agent"`) or an overrides object (`type: "agent_with_overrides"`). Today's topic is the third, which alters the configuration for one session.

*Easy case: independent fields.* The model and the system prompt can be changed together with no ordering concerns. In the Python SDK:

```python
session = client.beta.sessions.create(
    agent={
        "type": "agent_with_overrides",
        "id": agent.id,
        "system": None,
        "model": {"id": "claude-sonnet-5-6"},
    },
    environment_id=environment.id,
)
```

Here `None` removes the agent's system prompt for this session, and the model becomes `claude-sonnet-5-6`.

*Hard case: fields that depend on each other.* Two checks examine the effective configuration, that is, the values the session would have once inherited and overridden fields are combined. Each returns a 400 error.

1. Clearing `tools` fails while effective `skills` has entries, because skills rely on the `read` tool. With no effective skills, `null` or an empty array clears `tools`.
2. Clearing `mcp_servers` fails while effective `tools` includes an `mcp_toolset` that references one of the agent's servers.

*Question from the class:* "How do I get past the second check?" Override `tools` in that same create request with the `mcp_toolset` entries taken out, and clear `mcp_servers` alongside it. If the session also has skills, remember the first check and supply a trimmed list of tools rather than an empty one.